The metadata table is the first part of the title page that Step 2 of the clinical-trial-protocol Claude Code skill (Anthropic's anthropics/healthcare repository) generates. It is a simple markdown table with three entries: the Official Protocol Title, the NCT Number, which is assigned upon ClinicalTrials.gov registration and so stays a TBD placeholder, and the Document Date.

```
|Official Protocol Title:|[Full protocol title from synopsis]|
|---|---|
|**NCT Number:**|[TBD - to be assigned upon ClinicalTrials.gov registration]|
|**Document Date:**|[Current date in DD-MMM-YYYY format]|
```